**Can an agent in Claude Managed Agents call something I wrote myself, and do I get any say before it does?**

Yes to the first, and sometimes to the second. Add an entry with `"type": "custom"` to `tools` on `POST /v1/agents` (beta `managed-agents-2026-04-01`). This one exposes a project linter:

```json
{
  "type": "custom",
  "name": "run_linter",
  "description": "Run the project linter on a file",
  "input_schema": {
    "type": "object",
    "properties": {
      "file_path": { "type": "string", "description": "Path to lint" }
    },
    "required": ["file_path"]
  },
  "permission_policy": { "type": "auto" }
}
```

Under the `auto` permission policy a call can pause for your approval. When nobody is watching the run, answer `deny`, and never answer `allow` to every paused call. Once a call is allowed, your code runs the tool and returns the output in a `user.custom_tool_result` event.